**Hook exit codes in Claude Code**

Exit codes tell Claude Code how a hook finished. The hook-development skill in Anthropic's plugin-dev toolkit defines three cases:

- `0` means success, and the hook's stdout is shown in the transcript.
- `2` means a blocking error, and the hook's stderr is fed back to Claude.
- Any other code means a non-blocking error.

Of these, only `2` is described as blocking.